Async tools and event deltas each improve how responsive a Claude Managed Agents agent is, at different moments. Async tools concern the time when tool calls are running: the agent keeps working and can respond to your messages during that period. Event deltas concern the time when the model is generating: they are live previews of the agent's response text, delivered on the session event stream before generation has finished.